Timeout is the outcome a Claude app eval runner records when a test case hits its wall-clock ceiling, the hard cap on total time per case. The case is failed and logged as a timeout, not given a score of zero. Firing the ceiling frees the slot and ends further retries. It cannot abort the underlying request, however, so the call that timed out may go on running in the background.